**I'm new to the Claude API's Skills endpoints. I assumed creating a skill and listing my skills would need two different URLs, something with "create" or "list" in the name. Is that how it works?**

No. In the Claude API's beta Skills API, both operations use one path, `/v1/skills`, and the HTTP method decides which one runs. Sending a POST request to `/v1/skills` is the Create Skill operation. Sending a GET request to that same path is the List Skills operation.

```
POST  /v1/skills   Create Skill
GET   /v1/skills   List Skills
```

Neither path contains an identifier or an action word, so the method is the only part of the method-and-path pair that differs between creating and listing.